At its settlement-acceptance gate, the `matter-update` skill of the claude-for-legal litigation-legal plugin tells Claude to read the `## Who's using this` section of `~/.claude/plugins/config/claude-for-legal/litigation-legal/CLAUDE.md`. If the role recorded there is Non-lawyer, Claude asks whether the user has reviewed the settlement with an attorney. The reason given is that acceptance has legal consequences: it resolves claims, typically requires a release, and can affect insurance, tax and related matters.